**Running two teams, or reusing a team elsewhere**

Suppose you want a second named group of teammates alongside the first, or you want another Claude Code session to use teammates that already exist. Neither is possible at present. The group belongs to the single session it is scoped to, and that session holds no more than the one. This is the one-team-per-session limitation of agent teams, the experimental Claude Code feature where a lead coordinates teammate instances.